**What to ask the network security team for before an EFS setup**

Send three requests to the team that controls access to your Google Cloud project when it will host customer-owned storage for Enterprise Frontier Safeguards (EFS, beta). First, keep Anthropic's accounts outside any IAM deny policy. Second, make sure IP filtering leaves those accounts alone. Third, let them reach `storage.googleapis.com` whatever source they connect from. The third request applies where a perimeter is in place, and it takes the form of an ingress rule in VPC Service Controls.